# Decision Guide: China CDN or Zoom for Government in the Zoom Meeting SDK for Web

Two kinds of deployment need special configuration in the Zoom Meeting SDK for Web, according to the Zoom plugin's web reference in Anthropic's knowledge-work-plugins repository. The settings depend on who uses the app and on whether it runs Client View (the full-page `ZoomMtg` interface) or Component View (the embeddable `ZoomMtgEmbedded` interface).

**Are the users in China?** Use the China-specific CDN. The call has an ordering condition: it must be made before `ZoomMtg.preLoadWasm()`.

```javascript
// Set before preLoadWasm()
ZoomMtg.setZoomJSLib('https://jssdk.zoomus.cn/{VERSION}/lib', '/av');
```

**Is it a government application?** Apply for SDK credentials at the Zoom for Government (ZFG) Marketplace, marketplace.zoomgov.com. After that there are two options, a ZFG-specific npm package or ZFG endpoints set in code.

The package option changes the dependency version:

```json
{
  "dependencies": {
    "@zoom/meetingsdk": "3.11.2-zfg"
  }
}
```

The endpoint option depends on the view. A Client View app sets the library location with `setZoomJSLib` and passes the government web endpoint to init:

```javascript
ZoomMtg.setZoomJSLib('https://source.zoomgov.com/{VERSION}/lib', '/av');
ZoomMtg.init({
  webEndpoint: 'www.zoomgov.com',
});
```

A Component View app puts both settings into `client.init()`, using `assetPath` for the asset location:

```javascript
const client = ZoomMtgEmbedded.createClient();
client.init({
  assetPath: 'https://source.zoomgov.com/{VERSION}/lib/av',
  webEndpoint: 'www.zoomgov.com'
});
```

The `webEndpoint` value, `www.zoomgov.com`, is identical in both views. What differs is the asset address: Client View supplies `/av` as a second argument, whereas Component View appends it to the `assetPath` URL.